**The BigID plugin for Claude: what it contains**

The BigID plugin is listed on the Claude marketplace at claude.com/marketplace/plugins/bigid. It has two kinds of component. One is the official BigID MCP connector, which connects to bigid-mcp.bigid.cloud. The other is a set of skills that the listing describes as optimized and that are intended to help users explore, manage and act on their data.

Six skills are listed:

1. bigid-access-graph
2. bigid-create-assessment-template
3. bigid-create-jira-tickets-for-policy-violations
4. bigid-regulations-and-frameworks
5. bigid-security-posture
6. bigid-shadowai-and-ai-risk

Two of these show how the skills turn BigID data into a finished output. The bigid-access-graph skill draws on BigID Access Intelligence data, abbreviated ACI, and builds an interactive access graph from it. That graph shows the relationships among four things: users, groups, permissions and data resources.

The bigid-regulations-and-frameworks skill produces a document instead. According to the listing, it generates a compliance evidence report in PDF form using live BigID MCP data. The report is mapped against a standard, which can be a named regulation, a law, an executive order or a supervisory framework. An uploaded custom policy can serve as the standard as well.

These two skills therefore differ in both the data that they name and the thing that they return. The first works from ACI data and yields an interactive graph, while the second works from live BigID MCP data and yields a PDF.